**Split metadata and the choice of connector procedure**

Split metadata determines how a connector is set up when an OAuth authorization server already has a route on a Claude Enterprise MCP tunnel and is inside your network or has a source-IP allowlist that blocks Anthropic. Without split metadata, setting the **Tunnel OAuth configuration** replaces the standard connector steps. With it, look at `authorization_servers` in the MCP server's `/.well-known/oauth-protected-resource`. If the authorization server route's hostname is listed, continue with the standard steps. If it is absent, edit that document, because sign-in can fail otherwise.